`create_stream()` comes with a pitfall in the Claude API Rust SDK: once the stream has begun, the SDK makes no retry. A failure partway through the response reaches the application instead of triggering another attempt. When that failure is an API error, it takes the form `anthropic::StreamError::Event`, which has a `kind()` method. Code that streams should therefore expect errors after the first events have already been handled.